The `managed-agents-2026-04-01` beta header is added automatically by the Anthropic SDK on six namespaces of Claude Managed Agents (beta). Any method called under one of these is sent with the header, with no `betas` argument from the developer:

```
client.beta.agents.*
client.beta.environments.*
client.beta.sessions.*
client.beta.vaults.*
client.beta.deployments.*
client.beta.deployment_runs.*
```

Memory store calls under `client.beta.memory_stores.*` are outside this group and receive `agent-memory-2026-07-22`.